# Troubleshooting: files are missing after merging a duplicate project

**Applies to:** Claude Desktop on third-party (3P), after **Merge into existing** combined an imported project (the duplicate) with an existing project of the same name.

**Symptom:** The existing project lacks files or folders that the duplicate had.

**Diagnosis:** A merge treats three kinds of content differently.

* *Files that the import brought.* They stay in the duplicate's folder, which is in `~/Claude/Projects` by default. The folder has the project's name, plus a number such as `(1)` if a folder with that name already existed. Claude Desktop 20.10192.0 or later adds this folder to the existing project if it holds files. Earlier versions don't add it.
* *Files that you added yourself under **Files** on the duplicate's page.* In Claude Desktop 20.3155.0 or later, the folder with these files moves to the existing project.
* *Folders that you attached to the duplicate.* These move if they're outside the **Projects** folder of your Claude files folder.

**Fix when the duplicate's folder wasn't added:**

1. Open the existing project's page from the **Projects** page. Click the **Folders and tasks** link under the card, or the card itself if it has no such link.
2. Click **Add** next to **Folder**. Versions before 19.9903.0 have a **+** next to **Context** for the same action.
3. If the menu shows **Choose a folder** in place of **Recent**, select **Choose a folder**.
4. Select the duplicate's folder under **Recent**.
5. If the menu doesn't list the folder, select **Choose a different folder** instead.